**What's actually in the Claude for commerce repo? Code or just diagrams?**

Working code. Claude for commerce, the open-source blueprint at `anthropics/commerce-agents` on GitHub, contains three kinds of material.

First, both of its agents (a customer-facing shopping agent and a merchant agent for store operators) are implemented on three runtimes: the Messages API, the Claude Agent SDK, and Claude Managed Agents. Second, you get examples you can run for four verticals, namely retail, travel, telecom, and entertainment. Third, a Claude Code plugin scaffolds that same design against your own systems.

Treat all of it as a reference implementation for forking and adapting, since it is neither a supported product nor a hosted service.